**As an admin, how do I stop Claude Code plugin marketplaces from running header-generating commands on our machines without breaking our own marketplace?**

Those commands are called `headersHelper` commands: Claude Code runs them and sends their JSON output as HTTP headers for archive downloads. Two managed settings block them. Setting `disableCommandPluginSources` to `true` is the direct way. `allowManagedHooksOnly` blocks them as well, unless `disableCommandPluginSources` is explicitly set to `false`, so leaving that key unset doesn't lift the block.

Your own marketplace can keep working. Under either block, Claude Code still runs the command for a marketplace that managed settings themselves declare. Declare your marketplace in managed settings, and its `headersHelper` continues to run while the commands of other marketplaces are blocked.